If your plan is to have an agent pick up skills committed to GitHub, the sandbox type is already decided: it has to be a cloud sandbox. Claude Managed Agents (beta) finds such skills by scanning `.claude/skills` in a repository mounted on the session, and the mount is made with a `github_repository` resource. That resource is unsupported on self-hosted sandboxes, which leaves them unable to load skills from a repository.